Missing connector icons, an absent artifact preview, and connector widgets that do not appear are what users of Claude Desktop with Claude for Government see when a particular set of hosts is blocked. The app keeps running in that state. To provide those elements, the agency network allows hosts such as `www.google.com` and `www.claudeusercontent.com`, along with the others listed under Non-essential services in Required egress paths.